`converse_stream` on Amazon Bedrock delivers Claude's reply in chunks, which leaves two jobs for the application around it. One is storing the complete message once streaming has finished, since the text arrives in pieces rather than as a single block. The other is handling any errors that might occur while the stream is in progress. Both are typical parts of a real application, alongside sending chunks to the frontend and updating the UI.